A marketing analyst wants a weekly agent to summarize recent competitor news, and her draft of the opening instruction names specific calendar days. On a timetable, that wording would ask for the same days every week. The CLAUDE.md of the anthropics/launch-your-agent repository explains the cause: in a Claude Managed Agents scheduled deployment, the `initial_events` are replayed verbatim. The kickoff text, meaning the text that starts the agent's work, is therefore repeated exactly as written. The project's rule for the `launch-your-agent` skill follows from this: kickoff text must use relative dates and never literal ones. The analyst should replace the named days with wording such as "the past seven days", which still points to the right period each time it is replayed.